**Q: We run Claude Sonnet 4.6 with a 10,000-token thinking budget. I assume there's a conversion chart telling me which effort level equals 10,000 on Claude Sonnet 5.6?**

No such chart exists. Budgets and effort levels have no fixed mapping, so you find the right level by experiment. On Claude Sonnet 5.6, drop the budget from your Messages API request, use adaptive thinking (`thinking: {"type": "adaptive"}`, in which the model determines when and how much to think), and set a level in `output_config.effort`. Effort is the only request parameter that controls how much Claude Sonnet 5.6 thinks.

Begin with `medium`, then test two or three levels in total. Keeping the old `budget_tokens` setting isn't an option, since Claude Sonnet 5.6 answers it with a 400 error.